Sometimes a proposal for the Model Context Protocol (MCP) is supported by one guiding value and opposed by another. A ranking that says which value always prevails does not exist for such cases. The two considerations are instead weighed against each other, which is how conflicts among the MCP design principles, the eight principles that guide protocol proposals and tradeoffs, are handled.